An advisor who wants to see what the `/pre-meeting` skill will produce for a real household, once the firm's systems are connected, can read a made-up example. That example covers an invented couple, Jordan and Casey Miller, under the title "Quarterly Review Prep — Jordan & Casey Miller". Anthropic ships it with the onboarding skill of its Claude for Financial Advisors plugin, at the path `skills/onboarding/references/miller-demo.md` in the anthropics/claude-for-financial-advisors repository on GitHub.